Leaving room for double the output is Claude API guidance meant for models later than Claude 5.5, and so are the notes about stopping before the limit and about output that the response doesn't return. A developer using structured outputs on Claude Haiku 5.5, Claude Mythos Preview or another 5.5-or-earlier model can set these three aside when reading the troubleshooting entry "The JSON is cut off".